**Q: My Python service calls `client.messages.create` everywhere. What changes when the linked customer should be charged?**

Move that call to the beta client of the Anthropic Python SDK. Linked billing is in beta, and a request that sends `billing_policy` needs the `user-profiles-billing-2026-10-01` beta header, which goes in `betas`. `user_profile_id` names the user profile that holds the customer's connection.

```python
client = anthropic.Anthropic()

message = client.beta.messages.create(
    model="claude-opus-5-6",
    max_tokens=1024,
    messages=[{"role": "user", "content": "Hello, Claude"}],
    betas=["user-profiles-billing-2026-10-01"],
    user_profile_id="uprof_01HV9Z",
    billing_policy={"type": "billing_policy", "bill_to": "user_profile"},
)
```

The client runs as your operator service account. Two cautions apply. A test customer, meaning a second Claude organization of your own, pays real money for these requests like any other customer. A profile ID that belongs to a different linked customer bills that customer with no error.